**What does it take to get Claude's attention in an artifact comment?**

*I assumed anyone who can comment on our Claude Code artifact could just tag Claude. A colleague with the Commenter role says she can't. What's going on?*

Sending a comment to Claude is limited to people who can edit the artifact, the page Claude Code published to claude.ai. Being able to comment isn't enough.

Someone who can edit has two ways to do it from a thread on the page. They can send the comment with the **Send to Claude** checkbox selected, or they can mention `@claude` in the comment. Both methods activate the thread. On Team and Enterprise plans, you can give your colleague edit access by choosing **Editor** for her in the share dialog. Claude's handling of artifact comments requires Claude Code v2.1.221 or later.